**Q: Am I right that even with Cresta Conductor, developers still have to test the rule-bound parts of an agent?**

A: Correct. Conductor, Cresta's agent builder, draws on historical conversations to help teams identify where a human should stay in the loop and where the model can be given room to adapt. Setting those boundaries does not end the job. Developers still need to test the deterministic pieces, the parts governed by explicit business rules, against the requirements they are meant to enforce. They also need to revise those tests as the underlying business rules change.